**The empty `assistant` message in a stored thread conversation**

An empty `assistant` message has a defined place in your copy of a message-thread conversation on the Claude API. It stands for a turn that meets two conditions: it ended with no complete block, and you did not resume it. When the thread's requests enable Resumable Messages (beta, `resumption-2026-10-08`), such a turn stays in your saved conversation as an `assistant` message whose `content` is empty.